**Isn't "fallback credit" just free usage after Claude refuses?**

*A colleague mentioned it, and I pictured a refund for the refused call.*

It's narrower than that. Fallback credit is for retrying a refused request on another model without paying to cache the conversation twice. The refusal carries a token, and you send it with the retry within 5 minutes. When `usage.fallback_credit.status` is `redeemed`, only the part that the first model read from its cache is credited.

The feature is in beta under the header `fallback-credit-2026-07-01`, which you send on the first request. Supported models are `claude-fable-5-2`, `claude-mythos-5-2`, `claude-fable-5-1`, `claude-mythos-5-1`, `claude-fable-5`, `claude-opus-5-6`, `claude-opus-5-5`, `claude-opus-5`, `claude-sonnet-5-6` and `claude-sonnet-5-5`. If the token is `null`, the most common cause is that the request read nothing from the cache.